Tomás administers Microsoft 365 for an architecture firm. He added `claude-opus-5` to the add-in's configuration, yet the architects still cannot choose it when drafting email replies.

He had put the ID only in the `available_models` key of the manifest. Claude for Outlook doesn't add a model ID to its model menu when the ID appears only in that key, whether in the manifest or in the bootstrap response. On an LLM gateway that uses `gateway_api_format: anthropic`, the ID has to come back in the gateway's own model list:

```
GET /v1/models
```

Tomás adds Claude Opus 5 to the gateway as `claude-opus-5` and makes sure that this endpoint lists the ID for the tokens that his users hold. The add-in reads that list each time the Claude pane loads, so the architects close and reopen the pane without logging out.